# Code Structure in the Computer Use Demo

The Computer Use Demo is a quickstart in anthropics/claude-quickstarts, a GitHub repository from Anthropic. Its coding standards cover how individual functions are written, how data and interfaces are modeled, and how tools are built.

At the level of the function, Python code follows the PEP 8 style guidelines, and variables and functions carry clear, descriptive names. Each function should stay focused and serve a single purpose, and every Python function has type hints. The standards tell contributors to avoid inline comments, on the principle that code should be self-documenting.

Data and interfaces each have a prescribed form. Structured data is expressed with dataclasses, and `tools/base.py` is the file to consult for examples. Interfaces are defined with abstract base classes, abbreviated ABC. For error handling, the project names two classes, `ToolError` and `ToolFailure`.

Tools share a common parent. All of them must inherit from `BaseAnthropicTool` and implement its required methods; for a new tool, the methods to implement are `__call__` and `to_params`. Three result types are listed for tools, `ToolResult`, `CLIResult` and `ToolFailure`, and the author uses the one that is appropriate. `ToolFailure` therefore appears in two places in the guidelines, once as an error-handling class and once as a result type. Two more items finish the five-step list for creating a tool: the author adds comprehensive tests and documents the tool's parameters and return types.